One roster can list both the agents that a Managed Agents coordinator may spawn as session threads and a model that the session's primary thread may consult in the middle of a turn. Spawnable agents appear with `type: "agent"`, an `id` and a concrete int32 `version`. The consultable model appears with `type: "advisor"` and its id in `model`. That roster is the `agents` array inside a `multiagent` object of `type: "coordinator"`, as returned by the Claude API's beta Create Agent endpoint, `POST /v1/agents`, which requires the `managed-agents-2026-04-01` beta header.